**Q: We had a few sessions created after the backup was taken. Now that the self-hosted Claude Managed Agents database is restored, is there any way to save their output files?**

Yes, provided you act before sandboxes start. Sessions that are newer than the backup lose their `/workspace` files after sandboxes start, so copy those files while sandboxes are still held back.

A second group needs the same treatment: sessions that ended after the backup and that you just archived again on the restored database. Their `/workspace` files go away too.

In practice, do the copying once you have re-paused agents and repeated your archives and deletes, and before you run `docker compose up --build -d` on Docker Compose or `helm upgrade` on the sandbox chart on Kubernetes, since those commands start sandboxes.